Once her worker process has picked up a job from an agent environment, Anjali, a platform engineer, wants it to acknowledge the job, check in periodically, and halt the job when asked. She had begun writing raw HTTP calls for each step.

The Anthropic Python SDK already wraps these calls in the beta resource `client.beta.environments.work`, which manages an environment's work items. All three methods send a POST to an action path below `/v1/environments/{environment_id}/work/{work_id}`, ending in `/ack`, `/heartbeat` or `/stop`.

```python
work = client.beta.environments.work.ack(work_id, environment_id=environment_id)
beat = client.beta.environments.work.heartbeat(work_id, environment_id=environment_id, **params)
work = client.beta.environments.work.stop(work_id, environment_id=environment_id, **params)
```

`client` is the SDK client, `params` stands for request parameters, and `environment_id` is keyword-only. The return types differ: `ack` and `stop` give a `BetaSelfHostedWork`, while `heartbeat` gives a `BetaSelfHostedWorkHeartbeatResponse`. The `ack` signature has no `**params`.